Fatima leads a team and scans her list of Claude Code background sessions each morning. She notices a session that failed overnight sitting under `Completed`, and another whose pull request has failing checks listed as `Ready for review`. It looks like a mistake.

It's how agent view, the research-preview screen opened with `claude agents`, groups sessions. The groups that need you come first: `Ready for review` and `Needs input` sit above `Working` and `Completed`. These group names don't map one-to-one to session states. A session moves to `Ready for review` when it has an open pull request that needs review or has failing checks. `Completed` collects finished, failed and stopped sessions together.

So Fatima shouldn't read `Completed` as success; she checks each row there to see how the session ended.